**Annotated listing: a TypeScript host check and how it reaches the toolset**

This listing shows an example URL check for the TypeScript SDK's browser toolset (beta). It illustrates the technique and is not a production policy.

```typescript
const ALLOWED_HOSTS = ["example.com", "iana.org"];
const SCHEME_PREFIX = /^[a-z][a-z0-9+.-]*:/i;

function isAllowed(url: string): boolean {
  if (url.toLowerCase() === "about:blank") {
    return true;                                                        // (1)
  }
  const withScheme = SCHEME_PREFIX.test(url) ? url : `https://${url}`;  // (2)
  const parsed = URL.parse(withScheme.replaceAll("\\", "/"));           // (3)
  const host = parsed?.hostname ?? "";
  const listed = ALLOWED_HOSTS.some((name) => host === name || host.endsWith(`.${name}`)); // (4)
  return (parsed?.protocol === "http:" || parsed?.protocol === "https:") && listed;        // (5)
}

function urlPolicy(ctx: BetaURLContext, url: string): void {
  if (!isAllowed(url)) {
    throw new ToolError(`blocked: ${url} is not on an allowed host`);
  }
}
```

(1) `about:blank` in any letter case is the only address that skips the remaining tests.

(2) The pattern is anchored at the start and ignores case. A URL without a scheme receives `https://`.

(3) Backslashes become slashes before parsing, matching how a browser reads a web URL. The Python version parses with `urlsplit` and returns `False` on `ValueError`.

(4) A host passes when it is a listed name or a subdomain of one.

(5) Only `http` and `https` are accepted. This matters because the SDK does not check a URL's scheme.

To apply the policy, construct your driver, a subclass of `BetaAbstractBrowserToolset20260801`, with `new MyBrowser(backend, { urlPolicy })`, where `backend` is your browser automation wrapper. The constructor declares `options: Omit<BetaBrowserToolsetOptions, "browserState"> = {}` and spreads it into `super({ ...options, browserState: ... })`. Python does the same forwarding with `super().__init__(**options)`.

`BetaURLContext`, the base class and the result types are imported from `@anthropic-ai/sdk/helpers/beta/toolsets`. Input types such as `BetaBrowserNavigateInput` live in `@anthropic-ai/sdk/resources/beta`.